**Our test call through a Claude Enterprise MCP tunnel logged `202`, not `200`. Did it pass? And how do I know which line is ours?**

It passed, provided the `202` was logged at the time of the request. In the `mcp-proxy` log, each `request completed` line carries the connector's hostname in `request_host`, which identifies your line, and your MCP server's response in `status`. Either `200` or `202` at the time of the call means the tunnel works. A `401` that appears before the member signs in is normal. When the call has no line at all, or shows some other status, move on to finding where the request failed, using the tunnel client's and proxy's logs.